**Do prompt cache entries I already paid the 1-hour price for get orphaned when later requests ask for a different duration?**

They stayed readable in both cases Anthropic checked on October 21, 2026, using the Messages API with Claude Fable 5.1, Claude Opus 5.5, Claude Sonnet 5.5 and Claude Haiku 5.5. First, on a conversation cached at 1 hour, a 5-minute request read everything and wrote only its new turn, 12 times out of 12. Second, when a 5-minute conversation switched to 1 hour, a system prompt that had been cached at 1 hour from the first request was still read, again 12 of 12.

Entries written at 5 minutes behaved differently: the first 1-hour request that added a turn did not read them.